**I'm new to all this and browsing the Claude for Healthcare plugin. Pulling fields out of notes sounds pretty low-level. What would anyone actually build on top of clinical-note-extract?**

Its README positions it as exactly that kind of base layer, calling it "the extraction primitive" that other work sits on. Five uses are named:

- care-gap detection
- adverse-event surveillance
- trial-eligibility screening
- prior-auth evidence assembly
- registry abstraction

The skill's own job is narrower than any of those. Given clinical notes and a schema of variables, it returns one record per note, with each value tied to the verbatim text it came from and with explicit nulls for absent values. Anthropic's plugin is experimental and not validated for clinical use, so it should not drive patient-care or coverage decisions without qualified human review.